**I assume a shared AI memory like KoalaFix is just a pile of notes with no way to tell if anyone stands behind them. True?**

That isn't how KoalaFix describes its memory. In KoalaFix, a connector in the Claude marketplace that gives a software team one memory across its AI tools, facts show who checked them and when. A reader can therefore see both the person who confirmed a fact and the time of that check. The shared memory also covers activity as well as knowledge: agents can see who is working on what. In the listing's words, "Facts show who checked them and when, and agents can see who is working on what."